**Four reasons to tune thinking**

Thinking, Claude's step of reasoning before a reply, has a default in the Claude API that is worth changing in four situations. The first is wanting to see how Claude arrived at an answer. The second is receiving shallow answers to hard questions. The third is paying for more reasoning than routine requests need. The fourth is running long agent tasks during which users cannot tell what is happening.